Four numbers sit at the top of a report from the Claude Cookbook "Tool evaluation" notebook (September 10, 2025). They tell a reader how many tasks were answered correctly (as a fraction and a percentage), how many seconds a task took on average, how many tool calls a task made on average, and how many tool calls the run made overall. The Python string that lays out these figures is named `REPORT_HEADER`, and it is filled in with `.format`.

```python
report = REPORT_HEADER.format(
    correct=correct,
    total=len(results),
    accuracy=accuracy,
    average_duration_s=average_duration_s,
    average_tool_calls=average_tool_calls,
    total_tool_calls=total_tool_calls,
)
```